**`role: "system"` messages instruct but don't guarantee**

A `role: "system"` message delivers an operator instruction to Claude in the middle of a Claude API conversation, on models that accept system messages. Sending one does not guarantee that Claude follows the instruction. A limit that must hold, such as a read-only mode in which nothing may be modified, therefore belongs in the code that runs the application's tools. That code can decline to carry out a file edit whether or not Claude complied with the message.